Marta wants to commit her database assistant's settings to the team repository. Her draft file has the full Postgres address in it, password included, and she keeps deleting that line by hand before each commit.

Her assistant runs on the Claude Agent SDK and uses DBHub, a Model Context Protocol (MCP) server for querying databases. DBHub resolves `${DATABASE_URL}` from the process environment when it loads its config, so the connection string can stay out of `dbhub.toml`. The file holds only the placeholder:

```toml
[[sources]]
id = "production"
dsn = "${DATABASE_URL}"
```

Before running the Agent SDK script, she sets the variable, replacing the placeholder values with her own database details:

```bash
export DATABASE_URL=postgresql://user:password@localhost:5432/mydb
```

She also keeps `readonly = true` on the file's `execute_sql` tool, since that tool otherwise runs writes as well.